After being throttled, a real-estate platform's export worker calculates its pause from the timestamp showing when its Claude budget refills, and resumes at that exact second. A teammate asks why it ignores the other wait value in the response.

The teammate is right. A 429 from the Claude Compliance API includes `retry-after`, the number of seconds to wait, and that value might contain a small safety margin beyond `anthropic-ratelimit-requests-reset`. Honor `retry-after`. When the header is missing, for instance because an intermediary stripped it, use exponential backoff that starts at 1 second and doubles up to 60 seconds. In Python, with `attempt` starting at 0:

```python
def wait_seconds(headers, attempt):
    value = headers.get("retry-after")
    if value is not None:
        return int(value)
    return min(2 ** attempt, 60)
```